**Q: Is there something for jotting notes on students during a math lesson from the `k12-lesson-plan-creation` skill?**

Yes, Anthropic's skill defines an observation template, the `id: "observation_template"` document in `lesson.json`. It has four sections:

```
sections:
  "How to use this"        one-paragraph instructions
  "Look-fors"              from_shared:look_fors
                           fill_table headers=[Student, Strategy seen, Next step] blank_rows=8
  "Anticipated challenges" from_shared:misconceptions
  "Exit-ticket sort"       from_shared:exit_ticket
```

The space for notes is under "Look-fors", where the student responses to watch for are followed by a `fill_table` with 8 blank rows and columns headed Student, Strategy seen and Next step. "How to use this" is a single paragraph of instructions. "Anticipated challenges" pulls in the lesson's misconceptions, and "Exit-ticket sort" pulls in the exit ticket.